**When staff ask for a higher Claude Enterprise limit, can I see those asks programmatically, or only in the claude.ai interface?**

They are available over the Spend Limits API, where they are called *spend limit increase requests*. A member creates one by clicking **Request more usage** in claude.ai, and you read them through two endpoints. `GET /v1/organizations/spend_limit_increase_requests` lists the requests, while `GET /v1/organizations/spend_limit_increase_requests/{id}` fetches one by its ID. Both need an Enterprise Admin API key with the `read:spend_limits` scope. Requests arrive with the context you need to decide on them: a pending one normally includes a `spend_summary` showing the member's current effective limit and period-to-date spend, although that field might be `null` if it could not be computed.